**Q: Blank file, Python, goal is a Claude Message Batch that runs from submission to results. What belongs at the top?**

Four imports and a client:

```python
import anthropic
import time
from anthropic.types.message_create_params import MessageCreateParamsNonStreaming
from anthropic.types.messages.batch_create_params import Request

client = anthropic.Anthropic()
```

The `anthropic` package supplies the client, whose `client.messages.batches` methods talk to the Message Batches API. The standard `time` module is there for `time.sleep()`, because batches are processed asynchronously and the script pauses between status checks. `Request` represents one entry of the batch, and `MessageCreateParamsNonStreaming` holds that entry's parameters, such as the model and messages. The two types live in different modules: `Request` comes from `anthropic.types.messages.batch_create_params`, while the params type comes from `anthropic.types.message_create_params`.